**Q: Array ends with the user's question. Can I append an effort system message after it and have Claude's answer to that question use the new level?**

Yes. In the Claude API's per-message effort beta, the position of the `system` message decides which turn starts the new level. Directly after a `user` turn with new input, it applies to Claude's reply to that turn:

```json
{"role": "user", "content": "List the steps again."},
{"role": "system", "content": [], "output_config": {"effort": "low"}}
```

In any other position, such as after an `assistant` turn, the level starts at the next `user` turn with new input. A turn made only of `tool_result` blocks isn't new input. Send the `mid-conversation-output-config-2026-07-01` beta header in both cases.